Alerting IT when quality drops, reporting meeting quality against an SLA, understanding bandwidth usage patterns for capacity planning, diagnosing call quality problems in real time, and tracking network quality across a whole organization are five jobs served by one telemetry feed. The partner-built Zoom plugin in Anthropic's knowledge-work-plugins GitHub repository lists them as the use cases for Zoom's Quality of Service Subscription, or QSS.